An online tutoring company has a scheduling agent on Claude Haiku 4.5 that too often leaves a multistep job half done. Its lead engineer wants evidence before trying the newer small model.

Anthropic measured both on an internal set of 79 scripted agent tasks in eight areas, including memory, multiagent and long-context work, run as Claude Managed Agents sessions. Claude Haiku 5.5, with effort set to `medium`, passed 91% to 93% of attempts across three runs on October 8 and 9, 2026. Claude Haiku 4.5 passed 63% in one run on October 8. An attempt counted only if the grader, Claude Sonnet 4.6, marked every checklist line as met.

These figures compare each model as served, not at equal settings: neither was sent a thinking setting or output limit. The engineer should run Claude Haiku 5.5 on the company's own scheduling tasks before switching.